Every evening Omar starts a long refactoring task through Claude Desktop on a Linux workstation in the office, then closes his laptop. Every morning the task turns out to have died at the moment he disconnected.

Claude Code in a Claude Desktop SSH session can keep running on the remote machine after Desktop disconnects, but a Linux logout setting can cut it short. If systemd-logind's `KillUserProcesses` setting is `yes` and applies to the user that Desktop logs in as, that user's processes end as soon as the SSH connection closes.

Omar asks the workstation's administrator to check that setting. To let tasks continue after a disconnect, the administrator exempts the user, for example with the `KillExcludeUsers` setting.